**When isolation headers are missing from a Zoom web app**

Unconfigured headers, or a browser without support for cross-origin isolation, leave a Zoom Meeting SDK Web app without JavaScript's shared-memory API. The Zoom plugin's guide has the developer open the Network tab in DevTools to see whether the headers actually go out. They belong on ALL responses, since covering the HTML alone is not enough, and a CDN or proxy should be checked for conflicting headers. The error message tied to this situation is "SharedArrayBuffer is not defined".